# Code review: Claude Code preferences committed to the wrong file

**Change under review**, in the project's `.claude/settings.json`:

```json
{
  "defaultToAgentsView": true,
  "diffTool": "terminal",
  "copyFullResponse": true
}
```

**Blocking: none of these lines will take effect.** All three are global config keys, which Claude Code reads from `~/.claude.json` and ignores in `settings.json`. The same is true of `autoInstallIdeExtension`, `claudeInChromeDefaultEnabled` and `copyOnSelect`. Please drop the change and put the same JSON in your own `~/.claude.json`, or set the values through `/config`.

**On `defaultToAgentsView`.** Once it is in the right file, `true` makes a bare `claude`, with no arguments, open agent view in place of a new conversation. The default is `false`. If agent view is turned off, `true` won't open it.

**On `diffTool`.** The value is valid, since the key accepts `"auto"` or `"terminal"`. It applies when a VS Code or JetBrains IDE is connected and Claude Code asks you to approve an `Edit` or `Write` change. The default, `"auto"`, opens that diff in the IDE's diff viewer, while your `"terminal"` keeps it in the terminal.

**On `copyFullResponse`.** Consider whether you use the `/copy` picker. At the default of `false`, a response containing code blocks or blockquotes lets you choose one block or the full response. Setting `true` removes that choice, and `/copy` takes the full response each time.